The migration guides for Claude Opus 4.7 are meant to be read before an application moves off Claude Opus 4.6. Opus 4.7, released on April 16, 2026, differed from Opus 4.6 in two ways that affect an upgrade: it included an updated tokenizer, and it introduced API breaking changes. Replacing the model name alone is therefore not a complete migration plan.